A birdwatching trip advisor lets Claude use server tools before returning suggestions as schema-shaped JSON. Its developer assumes the Claude SDK quietly tries again whenever a reply is unusable, but users sometimes get a blank card. With structured outputs on models later than Claude 5.5, a reply that misses the schema can stop with `schema_enforcement_failed`, and the SDK does not retry at that stop reason.

The application has to do it: discard the failed response, then send the same request again from its own code. No rewrite is needed first, because the request is valid and a second attempt can succeed. One side effect deserves planning. Server tools might already have run during the failed attempt, and they can run again on the resend. On a message thread, the resend goes in a new create request.